Connector permissions in Claude define what Claude may do in an external service once that service is connected. Connecting grants Claude access to read data in the service and sometimes to modify it. This access is scoped, meaning the permissions are specific to what the connector needs. A user can toggle individual permissions on and off within each application's menu.